**`processed_at` and `type` from the thread events list call (Python SDK)**

`type` and `processed_at` can be read on each event yielded by `client.beta.sessions.threads.events.list`, the Python SDK method for a session thread's past events in Claude Managed Agents (beta). The method takes the thread ID and `session_id`, and iterating over it pulls the thread's complete history instead of a live feed.

```python
for event in client.beta.sessions.threads.events.list(
    thread.id,
    session_id=session.id,
):
    print(f"[{event.type}] {event.processed_at}")
```